A workbench where developers run, manage and scale agents is the goal behind the "agentic development environment" that Warp is building. The foundation for that workbench is an open-source terminal, which Anthropic's case study credits with more than 60k stars on GitHub. The same study lists Warp as a startup in the software industry, located in North America and using the Claude Platform.